"AI can handle" is one of three task categories in Claude Academy's course AI Fluency for Small Businesses, used when sorting repetitive work by AI-appropriateness. It covers standardized responses, documented information and clear repeatable processes. Answering FAQs about hours, return policy or service offerings is the course's example. The other two categories are "AI can assist, human decides" and "Human should handle".